**Telling API errors from transport failures in Go**

A Go program that calls the Claude API often needs to know whether the API reported a problem or the connection itself failed. Error responses and error events sent within a stream both surface in the Anthropic Go SDK as the same single type, `*anthropic.Error`. Failed connections, client timeouts and mid-stream drops arrive as some other non-`nil` error. The test is `errors.As(err, &apierr)` after a call and `errors.As(stream.Err(), &apierr)` for a stream, after which you compare fields on `apierr`.

```go
var apierr *anthropic.Error
if errors.As(stream.Err(), &apierr) {
	// an error event arrived in the stream
}
```